**`cache_control` placement rules for `tool_definition`**

`cache_control`, the field that sets a prompt cache breakpoint, has two possible homes when a tool is defined by value in a Claude Messages API system message: on the `tool_addition` block itself, or inside the `definition` object. Use one of them, never both. Wherever it sits, it counts toward the request's breakpoint limit. A deferred definition, one with `defer_loading: true`, can't carry `cache_control`. These rules apply under the `inline-tools-2026-09-15` beta header.